**Retrying after 429 or 503, and the message read rate limit (Safety Cases API)**

Status codes 429 and 503 from the Safety Cases API call for a retry at a later time. One extra rule applies on Claude Platform on AWS and on Claude Models on Google Cloud (Anthropic managed). There, message reads, which are requests to read a flagged message, have a rate limit, and you should keep them within it.